**Replacing or revoking a scheduled task's API token**

The bearer token of a Claude Code cloud scheduled task is limited to starting that one task, and no two tasks share a token. Swapping it for a new value invalidates the old one right away and displays the replacement a single time; the control is **Regenerate**. Shutting off API access altogether also takes the API trigger away, again with immediate effect; for that, click the neighboring trash icon, **Delete token**. Find both in the **Edit scheduled task** dialog, inside the API trigger's panel. Cloud scheduled tasks, formerly routines, are in research preview.